The head of a valuation team wants to see, step by step, where the live numbers come from and where the method gets applied before he lets an AI agent draft his comparables.

Anthropic's December 2025 article on skills and MCP servers lays out an example workflow for its comparable company analysis skill. MCP (Model Context Protocol) servers connect Claude to S&P Capital IQ, Daloopa and Morningstar for live market data, and the skill defines what to do with it. The workflow has four steps:

1. The skill identifies which data sources to query (discovery).
2. The MCP connections pull live financial data.
3. The skill applies the methodology and formats the output (orchestration).
4. The skill validates the result against compliance requirements (performance).

Only the second step belongs to MCP, and the other three belong to the skill.